**Capability versus oversight in a Claude Agent SDK agent**

Configuring an agent raises two separate questions. The first is what the agent is able to do, such as analyze files, modify code or run terminal commands, and the Claude Agent SDK answers it with tools. The second is how closely a person should supervise the agent, and the setting for that is the permission mode. Choosing `Read`, `Glob` and `Grep` is a tool decision, while choosing `acceptEdits` to auto-approve file changes is a permission mode decision.